With launch ten days away, the maker of a language-practice app plans to add analytics afterward and see what looks good. Her cofounder asks how they will know whether the numbers mean anything.

Anthropic's Founder's Playbook advises the opposite order: establish the measurement framework before the first user shows up. Founders use Claude to define which metrics matter for their product and what the benchmarks are. Specifically, they set retention benchmarks, activation criteria, and Day 7 and Day 30 targets before releasing the MVP, the minimum viable product. The guide's reasoning is that founders who mistake early traction for product-market fit typically started tracking data after launch, with metrics chosen to assess what was working rather than to surface what wasn't. The pair should spend part of those ten days writing their targets down.